# updateViaUpdatesHost in Claude Desktop on 3P

`updateViaUpdatesHost` is the setting to change before blocking claude.ai and api.anthropic.com in a Claude Desktop on 3P deployment (Claude Desktop on a third-party provider) that is managed with MDM (device management) or a bootstrap server. By default, the app in those deployments reads its update feed from those two hosts. Admins set `updateViaUpdatesHost` to `true` and allow releases.claude.com. The alternative is to turn off auto-update and distribute new versions themselves.